**Qualified Health and the UT System: chart review with Claude**

Qualified Health and the University of Texas System use Claude to complete chart reviews in minutes, Anthropic's case study reports. Those reviews previously required extensive manual abstraction, in which people pulled information out of patient records by hand. The two organizations also identify patients who benefit from medication optimization, therapeutic intervention or further discussion. Qualified Health's platform was built with Claude Sonnet 4.5.